**Three ways to cover a multilingual user base, and a simpler one**

A company whose customers write in many languages could maintain a model per language, run extensive translation, or hire moderators fluent in each supported language. The first two are what traditional ML typically requires, and the third is what human moderation requires. Claude's multilingual capabilities offer another route, because Claude classifies content in various languages with neither separate models nor extensive translation.